The `period` argument of `anthropic_effective_spend_limits`, a data source in the Anthropic Terraform provider, is an optional List of String that restricts the spend-limit report to the limit periods it names. When `period` is omitted, the data source returns one row for every period in which each member resolves a spend limit. Passing an empty list behaves differently from omitting the argument: an empty list matches nothing.

```hcl
data "anthropic_effective_spend_limits" "monthly" {
  period = ["monthly"]
}
```